**Recording why a question got no answer (TypeScript Agent SDK)**

A question from the `AskUserQuestion` tool can go without an answer in three ways, and an app built on the TypeScript Agent SDK has a value for each. Closing the question is `dismissed`. Sending a chat message in place of an answer is `replied_in_chat`. Skipping it is `skipped`. The app puts the value in the `unanswered` key of an `annotations` entry on `AskUserQuestionOutput`, next to the optional `preview` and `notes` strings.

```typescript
import type { AskUserQuestionOutput } from "@anthropic-ai/claude-agent-sdk/sdk-tools";

type Annotation = NonNullable<AskUserQuestionOutput["annotations"]>[string];

const userClosedIt: Annotation = { unanswered: "dismissed" };
```